The lead-finder skill, part of Anthropic's Small Business plugin in the GitHub repository anthropics/knowledge-work-plugins, derives an Ideal Customer Profile, a description of the customers a business should seek, from customers who already pay. It does not take the profile from the owner's own description. The skill's reference guide, `icp_method.md`, gives the reason: "Owners describe aspiration; the data describes reality, and the two are usually different in an important way."